An application that listens for `session.status_idled` events, which signal that an agent is waiting for input, is using a capability that is not eligible for HIPAA. The reason lies in where the capability sits. HIPAA ineligibility covers every sub-feature of Claude Managed Agents, a beta product, and delivery of these events to a registered HTTPS endpoint is one such sub-feature: Managed Agents webhooks.